**Missing content or unfamiliar phrasing: which score detects it?**

A lawyer has written the reference summary of a lease, and a developer compares Claude's version against it. One concern is whether the expert's content is covered, which calls for a recall-oriented overlap measure: ROUGE. A separate concern is whether Claude's text uses similar phrases and terminology. That is a matter of precision over n-gram matches (shared word sequences), and the fitting metric is BLEU, which was first developed for machine translation and is adaptable to summarization tasks.